**Querying GitHub repositories from an agent**

Querying GitHub repositories from a Claude Agent SDK agent starts with a GitHub personal access token that can read those repositories. Set it before the run with `export GITHUB_TOKEN=YOUR_GITHUB_PAT`. The Python configuration below reads the variable and sends it as a bearer token over the HTTP transport. The URL points to the remote GitHub MCP server, which uses the Model Context Protocol (MCP), the open standard for connecting agents to external tools.

```python
mcp_servers={
    "github": {
        "type": "http",
        "url": "https://api.githubcopilot.com/mcp/",
        "headers": {"Authorization": f"Bearer {os.environ['GITHUB_TOKEN']}"},
    }
}
```